**Retention enabled for Claude Fable also reaches Claude Opus 5.6**

Is retention limited to the model that it was first switched on for? On Amazon Bedrock it reaches further. If retention is already on, perhaps because someone needed it for Claude Fable, and neither Anthropic nor AWS has confirmed the account for zero data retention, then Claude Opus 5.6 prompts and responses are kept too. The reason is scope: the Bedrock data retention setting spans the whole AWS account in every region where you set it, though an individual project can also carry its own setting.